# Decision Guide: Which Claude Science Do You Have?

The label on the screen won't settle this question. The closed Claude Science desktop app and the current Claude Science, which is part of Claude, both display the name "Claude Science." Each also has its own documentation, so identifying the right one determines which instructions apply to you. Three checks separate them.

**1. How did you get it?**

- You downloaded a separate app called Claude Science, or ran its install command on Linux: you have the old desktop app.
- You or your organization added it to Claude, which you use on claude.ai or in the Claude desktop app: you have the current Claude Science.

**2. Where do you open it?**

- In the separate Claude Science app, or with the `claude-science` command: old desktop app.
- In a chat in Claude on web, desktop, or mobile: current Claude Science.

**3. If it opens in a browser, what is the address?**

- An address on your own computer that starts with `http://localhost`: old desktop app.
- claude.ai: current Claude Science.

Seeing Claude Science in a browser tab proves nothing alone, because either product can appear in one. The address bar is what distinguishes them.

**What to read next**

| Your result | Documentation to use |
| - | - |
| Old, closed desktop app | Claude Science desktop app overview |
| Current Claude Science | Claude Science overview |
| Current Claude Science, not yet added | Get started |